**Where the repository plugin restrictions stop applying**

Claude Code is cautious with plugins that come from a repository: it requires workspace trust first, sends their MCP servers through per-server approval, skips servers declared as MCP bundles (`.mcpb` or `.dxt` files), and doesn't load background monitors. That caution exists because the content comes from the repository rather than from you. A plugin you keep in your personal directory isn't subject to the trust check or to those component limits. That directory is `~/.claude/skills/`, as opposed to a project's `.claude/skills/`.